A sales engineer has a plan: try the company's new Claude workspace for a month, keep his own Max account on the same work email as a fallback, and switch back if he prefers it. His company has just claimed its domain under Claude Enterprise, and the plan won't work.

Once a domain is claimed, personal accounts on it can't coexist with the Enterprise workspace. He has to pick one of two options. "Bring what you can" carries existing data into the organization's workspace, and "Start fresh" moves nothing. If the organization has turned on HIPAA readiness or customer-managed encryption keys (CMEK), only "Start fresh" is available.

Neither option is a trial. After data is transferred to the organization's workspace, it can't be moved back to a personal account. "Start fresh" can't be undone either.